**Telling Claude, inside the conversation history, that a tool came or went**

News of a changed tool set travels in the conversation itself. The application appends a message with `"role": "system"` to `messages[]` and puts one block in its `content`, naming the tool through `{"type": "tool_reference", "name": ...}` in the block's `tool` field. That block is `tool_addition` for a new tool and `tool_removal` for a revoked one; a message with a removal goes directly before an assistant message or at the very end. This is the Claude API beta mid-conversation tool changes, which needs a beta header such as `mid-conversation-tool-changes-2026-07-01` and is unavailable on Claude Sonnet 5.

```python
# Python
{"role": "system", "content": [
    {"type": "tool_removal", "tool": {"type": "tool_reference", "name": "send_email"}},
]}
```